**Q: I've shipped a few Zoom integrations, and my habit is to recheck SDK and API names against current docs before every release. Does the Zoom plugin's Video SDK Android guidance agree, or am I being overly careful?**

It agrees with you. The Video SDK Android 5-Minute Preflight Runbook, in the partner-built Zoom plugin of `anthropics/knowledge-work-plugins`, warns that SDK and API names can drift by version, and it says to validate current names against the docs or raw docs before release.

It lists two official places to check: https://developers.zoom.us/docs/video-sdk/android/ and https://marketplacefront.zoom.us/sdk/custom/android/index.html. For raw docs it points to two repo directories:

- `tools/zoom-crawler/raw-docs/developers.zoom.us/docs/video-sdk/android/`
- `tools/zoom-crawler/raw-docs/marketplacefront.zoom.us/sdk/video-sdk/android/`